# Troubleshooting: the stream goes quiet during a web fetch

**Symptom.** A streamed Claude Messages API response stops emitting events partway through and later resumes. The request includes a `web_fetch` entry in `tools`, which is how the Messages API enables the tool that retrieves webpages and PDFs.

**Cause.** The gap is expected. Fetch events travel in the same stream as the rest of the response, and the stream pauses while content is retrieved.

**Confirm it.** Look at the events on each side of the gap:

```sse
event: content_block_start
data: {"type": "content_block_start", "index": 1, "content_block": {"type": "server_tool_use", "id": "srvtoolu_xyz789", "name": "web_fetch"}}

event: content_block_delta
data: {"type": "content_block_delta", "index": 1, "delta": {"type": "input_json_delta", "partial_json": "{\"url\":\"https://example.com/article\"}"}}

// Pause while fetch runs

event: content_block_start
data: {"type": "content_block_start", "index": 2, "content_block": {"type": "web_fetch_tool_result", "tool_use_id": "srvtoolu_xyz789", "content": {"type": "web_fetch_result", "url": "https://example.com/article", "content": {"type": "document", "source": {"type": "text", "media_type": "text/plain", "data": "Article content..."}}}}}
```

Before the pause, a `server_tool_use` block named `web_fetch` opens, and `input_json_delta` events deliver the URL in `partial_json`. After it, a `web_fetch_tool_result` block arrives. Its `tool_use_id` equals the `id` of the call, and its `web_fetch_result` holds the `url` and a `document`. The response then continues.

**What to change.**

- Show a "fetching" indicator when the `server_tool_use` block starts, and clear it when the matching result block appears.
- Inspect the result's `content.type`. A failed fetch is represented as `web_fetch_tool_result_error` with an `error_code` inside a 200 response.
- To limit how many fetches occur, set `max_uses` on the `web_fetch` tool definition. Domain lists, `citations` and `max_content_tokens` belong on that definition too.